The Zoom plugin for Claude, a partner-built plugin in Anthropic's knowledge-work-plugins repository, gives a rule about package versions in its Video SDK Flutter troubleshooting notes: treat archive naming and package metadata independently, and verify the actual package version fields before rollout. The advice follows from an observed disagreement, in which a local package archive had a filename indicating `2.4.0` while its `pubspec.yaml` and changelog referenced `2.3.10`.